# Decision Guide: Managed Agent or Hand-Written Agent Loop?

Developers on Claude Platform can run an agent in two ways. A manual loop is code that you write and host: a `while` loop, a switch on the stop reason, and your own tool execution. A managed agent moves that loop to Anthropic's infrastructure. You define the agent once, hand it an environment, begin a session (a single run), and stream back events, the messages that report what the agent is doing.

Access does not decide the question, because managed agents are enabled by default on every API account. The shape of the work decides it.

**Signs that point to a managed agent**

- The loop would run for minutes or even hours.
- It would call many tools.
- There is state to keep or there are files to write.
- Work must resume after a network hiccup.

**The sign that points to a manual loop**

- You want full control over the loop. For many features, this is the right shape.

**How does a managed agent survive a lost connection?** The server stores each session's event history. After a drop, your app opens a new stream, lists the past events to find what it missed, and ignores any live event that the list already returned.

**A typical case.** A team wants a messy file share organized. The agent reads a spec of the target directory structure, walks the incoming folder, moves files into the correct project folders, archives duplicates and zero-byte files, and flags whatever it cannot confidently place. That session can run for minutes against thousands of files while a dashboard shows the activity live. The job is long-running and writes files throughout, so it fits a managed agent.